Claude for Financial Advisors, Anthropic's plugin for Claude Cowork, contains eight skills, each a ready-to-run advisor workflow named as a slash command. They are `/onboarding`, `/pre-meeting`, `/post-meeting`, `/compliance`, `/prospect-intake`, `/portfolio-rebalance-review`, `/alts-brief` and `/estate-and-tax-brief`. Together they span first-run setup, client meetings, compliance pre-checks, prospects, rebalancing, alternative investments, and estate and tax review.